**How to use the plugin, agent and skill changes in Claude Code 2.1.271**

These steps cover what version 2.1.271 of Claude Code changed for people who install plugins or write agents and skills.

**Accept one specific command at install or update.** First run `claude plugin install` or `claude plugin update` with `--json`, and read the command that the run displays. Then repeat the operation with the flag that 2.1.271 added to both commands:

```bash
--accept-command <sha256>
```

The flag accepts exactly the command that the earlier `--json` run displayed, and it is used instead of `-y`.

**Run a subagent without CLAUDE.md files.** Set `omitClaudeMd` in the agent's frontmatter, or in the JSON passed with `--agents`. Custom and plugin subagents can then run without the user, project and local CLAUDE.md files. Expect managed policy files to load regardless.

**Check inline shell commands against your permission rules.** If a skill or slash command contains inline `!` shell commands, note how auto mode treats them as of 2.1.271. Default-mode permission rules govern them, not the auto mode classifier. A command left undecided by every rule runs as a reviewed tool call.

**Know what the bundled `claude-api` skill now does.** The skill that ships with Claude Code was updated in two ways in this release. It enables `eager_input_streaming` on streaming custom tools, and it starts deliverable-shaped Managed Agents work with `user.define_outcome`.